A reader asking how extensions in general fit into the Model Context Protocol (MCP), as opposed to a specific one such as the Skills Extension, has two Final Specification Enhancement Proposals (SEPs) to consult. Extensions as such are the topic of a Standards Track proposal from 2025-01-21, SEP-2133 "Extensions". Their lifecycle is treated in a Process proposal from 2026-09-25, SEP-3392 "Extension Lifecycle".